Millions of tokens per minute is the volume one testing company reported serving by running Claude Opus on Azure Foundry, without specifying the Opus version. It called the model especially suited to its work, in which tests written in plain English are run through an interface to check that everything functions before a release ships. The company is Momentic, quoted when Anthropic announced that Claude in Microsoft Foundry was generally available.